**Where's the box for Claude Tag custom instructions in admin settings? And does it autosave?**

Open the Claude Tag admin settings at `claude.ai/admin-settings/claude-tag`, go to the **Channels** tab under **Claude's access**, and pick the page for the scope you want, meaning all of Slack, one workspace or one channel. The field is on that page's **General** tab, and its label depends on the scope:

- **Slack instructions** on the **Slack** page
- **Workspace instructions** on a workspace's page
- **Channel instructions** on a channel's page

There is no autosave. The field doesn't save as you type, so after editing you need to save from the bar that appears under the field.